**How to prepare for a client meeting with the Capital Group plugin for Claude**

This walkthrough follows someone who has a client meeting ahead and wants to draw on Capital Group's views while working in Claude.

1. **Confirm the account.** A Capital Group Capital Ideas Pro account is required to use the plugin, so check for one before anything else.

2. **Add the plugin.** Capital Group's page in the Claude Marketplace is at claude.com/marketplace/plugins/capital-group, and it carries an "Add to Claude" link. The plugin brings Capital Group's latest investment thinking into Claude.

3. **Start with the Outlook.** The Outlook comes from Capital Group twice a year, and the plugin lets users explore it.

4. **Ask follow-up questions.** After exploring the Outlook, users can question it further to dig deeper into themes, opportunities and risks. Someone preparing for a meeting might ask about the risks attached to a theme that the client is likely to raise.

5. **Collect charts.** Capital Group's client-ready charts can be both viewed and downloaded through the plugin. According to the listing, they are there to power the user's storytelling and to help clients make better investment decisions.

6. **Bring in articles.** Capital Group's client-ready articles are offered alongside the charts. The listing names client conversations as one use for these articles and charts, and it names research and due diligence as the other two.